**Anthropic's official plugin marketplace in Claude Code**

Anthropic's official plugin marketplace is a catalog of plugins, the installable bundles of skills, agents, hooks, MCP servers, and other components for Claude Code. Claude Code adds this marketplace for you the first time you start an interactive terminal session. There is one exception: if a managed policy blocks it, Claude Code does not add it.